Role IDs in the Claude API's example of a retrieved RBAC (role-based access control) Group start with `rbac_role_`, as in `rbac_role_016J8xVtKpDq3Wy9ZmN2hR4s`, while the group's own ID starts with `rbac_group_`. The example holds one role ID, and it still sits inside an array. That array is the `role_ids` field of the response from Get RBAC Group, the beta organization endpoint that Claude Enterprise organizations alone can call.